Whether a Ruby developer takes control of the conversation history from Claude's beta tool runner depends on where the change is made. Assigning a new messages array from within an `each_message` block or an `each_streaming` block is a takeover. The same assignment outside those two blocks is not one. The value being reassigned in both cases is `runner.params[:messages]`, on a runner created by `client.beta.messages.tool_runner`.